**Q: When a domain can't be verified, I figure the fix is to collect feedback from as many people as possible. Is that what Warp recommends for self-improving agents?**

No, the Warp team advises the opposite on that point. For a domain that isn't verifiable, it recommends first leaning on deterministic evals against golden outputs (reference outputs to compare with) wherever those exist. Where human feedback has to be used, Warp says to restrict it to domain experts: "don't open the floodgates." This fits the team's view that feedback quality matters more than volume, although volume helps. A small amount of detailed, domain-specific feedback from a senior engineer can be worth more than lots of cursory feedback.